A paralegal on a construction dispute has emails, change orders and meeting notes, and the same site visit turns up in six of them. The lead attorney wants a timeline that shows each event once and makes clear which ones matter to the client's argument.

The chronology tool in the Litigation Legal plugin for Claude handles this task. It builds a chronology from declared document sources and uploads. It extracts the dated events, de-duplicates them so that a repeated event such as the site visit is not listed over and over, and tags them by significance according to the matter theory, the position being argued in that case. It can also update a chronology, which helps when another batch of documents arrives. It is meant for use when someone asks to build a chronology.